Eight researchers at a market research firm no longer need extra capacity, and the Owner of its Claude Team plan has started stepping them down one name at a time in the member list.

For moving several members from Premium to Standard seats, the per-member Tier dropdown should not be used. The Owner should instead open Organization settings > Organization and access, click "Manage" under Total seats, then "Add or change seats," and set both the Premium and Standard totals in one submission.

The Premium total can be set below the number of members currently assigned to Premium. Those members are moved onto Standard seats automatically at renewal, which is the annual renewal date on annual plans. The Standard total cannot be lower than the current billable members. A single submission matters because only one scheduled seat change can be pending at a time.